**Keeping prompts consistent in Claude Code Action v1.0 workflows**

Consistency is the reason Anthropic's migration guide for `anthropics/claude-code-action` gives for preferring one layout when a prompt identifies a repository and pull request. Workflow authors can use GitHub context variables in the v1.0 `prompt` input, but the guide's tip is to present them in a standard form:

```yaml
- uses: anthropics/claude-code-action@v1
  with:
    prompt: |
      REPO: ${{ github.repository }}
      PR NUMBER: ${{ github.event.pull_request.number }}

      Review this PR for security issues
```

This recommended layout is the standard `REPO:` and `PR NUMBER:` format.